**Does `assume_role` in Claude apps gateway need any network changes? Our subnets are private, and I'm wary of hammering STS.**

It needs a route to STS. With `assume_role` on a Bedrock upstream (gateway running Claude Code v2.1.281 or later), Claude apps gateway calls STS while handling requests, so its private subnets must be able to reach `sts.<region>.amazonaws.com`. A NAT gateway, which the example AWS deployment already lists as a prerequisite, provides that path. An STS interface VPC endpoint works as well, provided it answers for that hostname.

The call volume is one STS call per hour for each active developer on each gateway replica. With 40 developers active on each of 3 replicas, that comes to 120 calls an hour.